**What does a "restricted compliance configuration" change about Claude Tag applies in Terraform? Does it block everything?**

Not everything. Under such a configuration, zero data retention being one example, the Claude Tag API refuses three kinds of request: setting up a channel, attaching a Bundle, and changing a setting.

Channel removal still goes through, and it does so even while Claude is on in the channel. Skip the usual step of applying `enabled = false` beforehand. `enabled` is a setting, so the API would refuse that change, and the removal doesn't need it.

Removal takes the channel's sessions and memory with it and can't be undone. The API is a beta that only Claude Enterprise organizations can use.